The OIDC Discovery Provider is the SPIRE helper that publishes `/.well-known/openid-configuration` and a JWKS endpoint for a trust domain's JWT signing keys. Each SPIRE trust domain has its own provider and its own keys. For Claude API federation, that means each domain is registered as a separate federation issuer, and a federation rule should be bound to the issuer that owns the SPIFFE IDs it matches. A rule matching IDs under `spiffe://prod.example.com/` belongs with the issuer registered for that trust domain.